**The `signature` field of a thinking block**

The `signature` in a Claude Messages API thinking block is an encrypted copy of the full thinking, which Claude can pick up in a later turn. A thinking block is the content block that returns Claude's pre-answer reasoning, and it includes the signature whether its text is a summary or empty:

```json
{
  "type": "thinking",
  "thinking": "",
  "signature": "EosnCkYICxIMMb3LzNrMu..."
}
```